# Reference Briefing: The Usage Report Endpoint in the Claude API

Anthropic's Claude API reference includes a page titled "Usage Report" in its beta organization analytics area. The page documents an operation named "Get Token Usage Over Time."

**Request.** The operation uses the HTTP method GET, and its path is `/v1/organizations/analytics/usage_report`. Written as a method and path, it looks like this:

```
GET /v1/organizations/analytics/usage_report
```

**Purpose.** The endpoint gets token usage over time across a date range. Tokens are the units of text that a language model reads and writes, so token usage is the quantity that this report measures.

**Status.** Two markers apply to this operation. It is documented among the beta parts of the API reference, and Anthropic's description of it opens with a [Legacy] tag. The description reads in full: "[Legacy] Get token usage over time across a date range."

**Where it is documented.** The Usage Report page is published on platform.claude.com at this address:

```
https://platform.claude.com/docs/en/api/beta/organization/analytics/usage_report
```

The documentation address and the API path differ in small ways. The address contains `beta` and the singular `organization`, while the API path begins with `/v1` and uses the plural `organizations`. Both end in `analytics/usage_report`.